Long context pricing charges Claude Haiku 5.5 requests higher prices when the prompt exceeds 100,000 tokens, and a few such requests can dominate a bill. In Anthropic's internal set of 79 Claude Managed Agents tasks, about 5% of Claude Haiku 5.5's requests crossed that line, yet they carried 73% of its cost. As a result, moving from Claude Haiku 4.5 to Claude Haiku 5.5 cut the token cost of the tasks by about 75%, although token prices fell by up to 90%.